Removing the outline from QuickDesign captions takes `--stroke-width 0`, turning off the bounce-in takes `--no-animation`, and shifting text downward takes a positive `--y-offset`. Placement is top, center or bottom via `--position`. Typography is changed with `--font` (any Google Font), `--font-size` and `--font-weight` (normal, bold, black), and colors with `--color`, `--highlight-color`, `--stroke-color` and `--background-color`, plus `--background-opacity` from 0.0 to 1.0. `--language` and `--words-per-line` round out the set. All of these are override flags of `quickdesign video subtitle`, applied over the chosen preset.

```bash
quickdesign video subtitle ./final.mp4 --style karaoke --stroke-width 0 --no-animation -o ./final-custom.mp4 --wait
```